Only Kenji checks for existing patterns before design crit at his agency's largest client, and the product keeps gaining new ways to do the same thing because other designers skip the step. He has considered writing a long checklist for them.

He already has something better: `/pattern-audit`, a custom skill he saved in Claude Cowork from a pattern consistency audit, which takes a pattern name, finds existing instances and recommends one to reuse. His customized skill carries the team's component inventory, its ownership map and its performance lookups. Kenji shares the skill with his teammates, and each designer calls it with one line, changing only the pattern name. Every designer then runs the same check before crit, and the design system stops growing five ways to do one thing.